# Audit log: Voyage AI model names found in an inherited repository

A contractor taking over a retrieval service listed every Voyage AI by MongoDB model in its configuration and noted the generation, successor, and vector size of each. The embedding dimension is the count of numbers in each vector.

| Found in config | Used for | Newer model | Dimensions of the model found |
| --- | --- | --- | --- |
| `voyage-3.5` | Help articles | `voyage-4` | 1024 (default), 256, 512, 2048 |
| `voyage-code-3` | Source files | `voyage-code-4` | 1024 (default), 256, 512, 2048 |
| `voyage-multimodal-3` | Slide screenshots | `voyage-multimodal-3.5` | 1024 only |
| `voyage-finance-2` | Earnings reports | See note 3 | 1024 only |
| `rerank-2.5` | Result ordering | `rerank-3` | Not an embedding model |

**Note 1.** `voyage-code-4` is optimized for code retrieval and for agentic coding applications, which matches the source-file index.

**Note 2.** `voyage-multimodal-3` vectorizes text interleaved with content-rich images such as screenshots of PDFs, slides, tables, and figures. The product roadmap adds recorded demos, and video calls for `voyage-multimodal-3.5`, which handles interleaved text, images, and videos. It also offers 256, 512, and 2048 dimensions besides its 1024 default.

**Note 3.** `voyage-finance-2` is optimized for finance retrieval and RAG (retrieval-augmented generation) and is classed as previous generation, like the legal model `voyage-law-2`. The MongoDB documentation page "Model deprecations, lifecycle states, and support" gives the lifecycle status and recommended replacement for each model, so the contractor will check it for all five rows.

**Note 4.** Each pair above shares a method. Text models use `embed()`, both multimodal models use `multimodal_embed()`, and both rerankers use `rerank()`. The repository has no contextualized chunk models, which would use `contextualized_embed()`.